**Piloting an artifacts feature with one group on Claude Enterprise**

*I'd like only our design group to get a feature. I left it off for the organization and enabled it in their custom role, but they still have nothing. What did I miss?*

The organization setting has to be on. On Enterprise plans, that setting is the main switch, and custom roles are the per-user switches underneath it. When a feature is off at the organization level, no custom role can grant access to it.

Turn the feature on for the organization first. For the Design template, that's Organization settings > Artifacts, under Templates. Custom roles then let you give the matching capability to specific groups, such as your designers, instead of the whole organization.